**How a hook learns which file changed**

Build-phase hooks in Claude Code should be fast and scoped to the file that changed, so the script first has to find out which file that was. For a hook registered with the matcher `Edit|Write`, the answer comes from running jq with the flags `-er` and capturing the result in a shell variable. The field to read is `.tool_input.file_path`, and jq must be available for the command to work.

```bash
#!/bin/bash
file=$(jq -er '.tool_input.file_path')
```